**Q: Can I let `/claude-api hillclimb` see my whole eval set? More data should mean a better search, and one baseline run seems like plenty.**

Both shortcuts undermine the result. `hillclimb`, the Claude API skill's command in Claude Code that searches for a cheaper configuration, depends on two settings.

First, hold out a split of tasks that the search never reads. Adoption of a change is judged on that split, which catches changes that fit only the tasks the search saw. In Anthropic's measurements, this caught prompt edits that had overfit.

Second, repeat the baseline before the first change. Identical runs of one starting configuration differed by several tasks in those same measurements. The repeats give the adoption gate, the check that accepts or rejects a change, a noise bar to compare against.